**Briefing: the Code with Claude session on memory and dreaming**

Code with Claude includes a session about memory and dreaming in Claude Managed Agents. Its listing is published on claude.com at `claude.com/code-with-claude/session/tyo-memory-and-dreaming`.

**The subject.** The listing states the session's theme in one line: "How memory and dreaming turn Claude Managed Agents into self-learning systems." Two things are named as the cause of that change, memory and dreaming, and the outcome credited to them is an agent system that is self-learning.

**First topic: memory architectures.** The session walks through design considerations for memory architectures. This part concerns how memory for an agent is designed.

**Second topic: dreaming.** The session also explains how dreaming works on memory. In its description, dreaming does two jobs: it verifies memory and it enriches memory. Both happen between sessions.

**A note on the word "session."** The term appears in two senses here. The Code with Claude session is the presentation itself. The sessions in the phrase "between sessions" belong to the agent, and the interval separating them is when dreaming does its verifying and enriching, according to the presentation's listing.